A developer who needs to migrate a legacy Instore integration to the Orders API can find that task covered in the Mercado Pago plugin for Claude Code. The same skill also acts as a wizard for integrating Mercado Pago products, namely SmartApps, Payouts, Wallet Connect, Marketplace, Subscriptions, Point, QR Code, Bricks, Checkout API and Checkout Pro. The plugin's marketplace listing places both the wizard and the migration under one skill name, `mp-integrate`.